**Q: I just joined a crypto fund and I'm still finding my feet. What does Anthropic suggest a firm like ours actually do with Claude?**

Anthropic's guide "The AI Investment Firm" has an entry for digital asset firms. It recommends starting with Claude in three areas: engineering, smart-contract review, and exchange-versus-chain reconciliation, which means checking exchange records against the chain.

The guide also names two processes distinctive to digital asset firms. One is treating on-chain data like any other market data. The other concerns transactions that have not yet been signed: unsigned transactions are decoded and simulated, so the signers can see what they're approving.